Vaults are the credential store of Claude Managed Agents (beta). They hold secrets such as MCP authentication and API keys used by CLIs and SDKs. A vault credential has one of three types:

- `mcp_oauth`
- `static_bearer`
- `environment_variable`

The SDK sets the `managed-agents-2026-04-01` beta header automatically on `client.beta.vaults.*` calls.